**Seeing how many tokens each tool group uses on Amazon Bedrock**

Suppose you use Claude Code through Amazon Bedrock and want token counts broken down by tool group. Claude Code measures them with Amazon Bedrock's count-tokens API: it submits the schemas of the tools, and the counts come from that request. The command that does this is `/context`. Correct per-group figures on Amazon Bedrock require Claude Code v2.1.196 or later, because earlier versions displayed 0 for each group.